Persistence is the reason a Claude Managed Agents (beta) agent gets made once and then referenced by ID. Consider a Java web backend that starts a session whenever a user submits a task. The handler for that submission should only load the saved agent ID and pass it to `client.beta().sessions().create`. The agent itself was provisioned earlier, during setup. Placing the Anthropic Java SDK's `agents().create` call inside the handler, on the request path, is the mistake to avoid.